**Q: I've run scanning programs for years, and my hunch is that with frontier AI the hard part shifts from finding issues to confirming them. Do Project Glasswing participants see it that way?**

Comcast's security chief does. Noopur Davis, EVP, Chief Information Security and Product Privacy Officer at Comcast, said in Anthropic's October 6, 2026 article that discovery is becoming faster and easier and that the volume of findings is enormous. "Validation of these volumes of findings is the new bottleneck," Davis said. Davis separated three stages: "a finding becomes a vulnerability only after validation confirms the underlying issue, and a vulnerability becomes exploitable only when it can actually be exploited in the target environment." Comcast used Claude Mythos Preview through the program.